A language-learning app splits its conversation practice between Claude Fable 5 and Claude Fable 5.1, and its traffic throttle is tuned to one combined ceiling. The developer wants to send the evening rush to Claude Fable 5.2 and keep the throttle as it is.

On the Messages API, the model switch is one string, shown in Python:

```python
model = "claude-fable-5"  # Before
model = "claude-fable-5-2"  # After
```

The throttle needs more care. Claude Fable 5.1 and Claude Fable 5 draw on one shared rate limit, while Claude Fable 5.2 has a separate limit of its own. The number the app was tuned to belongs to the older pair, so the developer should look up the organization's Claude Fable 5.2 rate limits before production traffic moves.